Analysts using a contract-comparison tool complain that it looks frozen while Claude reasons through two long agreements. The team added rotating canned messages like "Still reading…", which say nothing about what is really happening.

Thinking in the Claude API has display options, and they are what this team should examine. The options come with beta headers and have their own streaming behavior, so both the request and the code reading the stream may be involved. They are described at `https://platform.claude.com/docs/en/build-with-claude/thinking.md`. That page also says which models write progress updates. The team should look for its model there before designing a status panel around such updates. Since the tool may be tuned for cost later, the page's explanation of how thinking relates to effort, the parameter with levels that trade cost against quality, is relevant too.